Questions sent to an appliance-repair assistant are a sentence or two long, but its Claude API input token counts are huge. The developer can't see how such short messages cost so much.

Estimating the cost profile from the request-building code includes two checks for input bulk. One concerns reference material: is documentation or a manual inlined into every request? The other concerns media: do images, PDFs or large files enter the context at full size?

Reading the code, she finds that the whole service manual is pasted into each call, and that customers' photos of broken parts are passed along unmodified. Both go into the profile as findings. They fall under input-token hygiene, one of the free wins that lower what an application pays without lowering output quality. Free wins come before tradeoffs such as effort or model choice.